**Getting subagent text and thinking into stream-json output**

To see what subagents wrote and thought in Claude Code's stream-json output, that content has to be requested. Subagents are the agents that a session delegates work to. Claude Code 2.1.211 introduced two ways to ask for their text and thinking in that output. One is an environment variable named `CLAUDE_CODE_FORWARD_SUBAGENT_TEXT`, and the other is a flag named `--forward-subagent-text`.